Webinars have their own group of five Zoom webhook events, separate from the meeting events, in the webhooks reference of the partner-built Zoom plugin for Claude (anthropics/knowledge-work-plugins). Three concern a webinar being created, changed or removed: `webinar.created`, `webinar.updated` and `webinar.deleted`. The remaining two mark its start and its end, `webinar.started` and `webinar.ended`.